Worried about token use, an IT director at a publishing house on a Claude Enterprise plan wants nobody launching hours-long coding runs for now, and she has started editing custom roles one by one. An organization-wide switch is simpler. The runs are Claude Code dynamic workflows, which take large engineering tasks from start to finish in a single session and are on for the whole organization by default.

There are two ways to disable them for everyone. One is adding this setting to the managed settings in `managed-settings.json`:

```json
{
  "disableWorkflows": true
}
```

The other is for an owner to go to Organization settings > Claude Code and toggle Workflows off. A feature disabled at the organization level can't be granted by any custom role.